The Dockerfile in the Zoom plugin's Meeting SDK Linux reference (partner-built, anthropics/knowledge-work-plugins) uses `/app` as its working directory and copies the project files there. It compiles the demo with CMake and `make` while the image is built, and the container's command starts the compiled `meetingSDKDemo` binary.

```dockerfile
WORKDIR /app

# Copy project files
COPY . .

# Build
RUN cd demo && cmake -B build && cd build && make

CMD ["./demo/bin/meetingSDKDemo"]
```